**Where project configuration comes from in a GitHub Actions run**

Project-level configuration such as `CLAUDE.md`, `.mcp.json` and the `.claude/` directory is read by Claude from the working directory of the GitHub Actions step. The setup steps of the action execute from that directory too. Pointing the action at a directory thus amounts to launching Claude Code there, and the caller is responsible for that directory being trusted. This is how the Claude Code Base Action, anthropics/claude-code-base-action, treats its working directory.